**I never trusted this repo, so its hooks can't run when I call Claude Code from a script, right?**

They can. The workspace trust dialog, which holds back settings-file hooks until you accept it, belongs to interactive sessions. In a non-interactive session Claude Code shows no dialog and regards the folder as trusted, which means hooks defined in the repository's settings files execute even though you never approved that folder.

These count as non-interactive:

- SDK sessions
- `-p` runs
- `--init-only` runs
- sessions whose stdout is piped or redirected

The last item is easy to miss, since sending output to a file or another command is enough. Command hooks run with your full user permissions, so check an unfamiliar repository's `.claude/` settings files before running Claude Code there non-interactively.